# Design note: what belongs in CLAUDE.md for a Claude Agent SDK agent

**Context.** This note covers an agent built with the Python Claude Agent SDK that has summary knowledge, detailed data files, helper scripts and subagents. It follows the Claude Cookbook tutorial "The chief of staff agent" (September 12, 2025), which runs on `claude-opus-5-5`. `CLAUDE.md` is the file in the project directory that serves as the agent's persistent memory and instructions.

**Model for the split.** Treat `CLAUDE.md` as an "onboarding document" that orients the agent. Treat detailed files as "source systems" that the agent queries when precision matters.

**Contents of CLAUDE.md.**
- High-level context and strategy
- Company information and standards
- Pointers to where detailed data lives
- Guidelines on when to use high-level versus detailed numbers

**Rationale.** Writing context, preferences and standards once removes the need to supply them in each interaction, which lowers token usage and makes behavior consistent. The last two items exist because `CLAUDE.md` does not bind the agent to its own figures. An agent on `claude-opus-5-5` that can see both the file and a CSV may open the CSV for a more precise answer. That is expected and, in production, desirable, since the agent should locate the best data source.

**Script documentation.** Python scripts that the agent runs through the Bash tool go somewhere it can reach, such as `chief_of_staff_agent/scripts`, and need a description of what they are and how to call them. Placement of that description follows ownership. A script meant for the main agent, like `simple_calculation.py`, is described in `CLAUDE.md`. A script meant for a subagent, like `talent_scorer.py` for the `recruiter` subagent, is described in that subagent's own MD file.